`The model <model> is not available on your foundry deployment` is an error that the Claude Code CLI can show on Microsoft Foundry, with `<model>` standing for a model name. It can indicate that the model name Claude Code sent doesn't match a deployment in the Microsoft Foundry resource. Deployments are the Claude models created in that resource, each under its own name. Setting or pinning the model to an existing deployment's name fixes the mismatch, and so does creating the missing deployment.